# Worked example: from first eval results to a better Agent Skill

A developer has graded the first iteration of evals for a `csv-analyzer` Agent Skill, running each test case with and without the skill. One test case asks for a bar chart of the top 3 months by revenue, and its assertions are the verifiable statements checked against the output.

Suppose "The output includes a bar chart image file" always passes in both configurations. The model handles that unaided, and keeping the check would inflate the with-skill pass rate without reflecting real value, so the developer replaces it.

"The chart title or caption mentions revenue" passes only with the skill. That marks a place where the skill clearly helps, and the developer traces which instructions or scripts were responsible.

A manual review comes next, saved per test case as `feedback.json` next to the eval directories in the workspace:

```json
{
  "eval-top-months-chart": "The chart is missing axis labels and the months are in alphabetical order instead of chronological.",
  "eval-clean-missing-emails": ""
}
```

The blank entry means the email-cleaning output looked fine and passed review.

Reading the execution transcripts, which log what the model did in each run, the developer notices that every run wrote its own similar data parser. That is the signal to bundle one parser into the skill's `scripts/` directory.

Finally, the developer hands an LLM the failed assertions, the feedback and the transcripts together with the current `SKILL.md`, and asks for proposed changes. This is the most effective route from signals to improvements, because an LLM can synthesize patterns across all three that would be tedious to connect by hand.